When an agent needs an account at a third-party service, an AgentMail inbox can act as its identity, and the account is created with AgentID. A related need is seeing which services a given inbox is already registered with. Both tasks belong to the `agentid` component, which is included in the AgentMail plugin listed in the Claude marketplace.